Lift gates at a ski resort are rejecting valid passes, and a developer is scripting extra Claude room for the engineer handling it. His draft has a single step, raising the ceiling, and nothing that says what to return to afterward.

With the Spend Limits API, available to Claude Enterprise organizations only, a temporary incident raise has two steps in a fixed order. Read the member's effective cap (the limit that currently applies) and record it for the rollback. Write the higher amount after that. In the Python SDK's beta namespace:

```python
client = anthropic.Anthropic()

effective_limits = client.beta.organization.spend_limits.effective.list(
    user_ids=["user_01AbCdEfGh"], period=["monthly"]
)
for effective_limit in effective_limits:
    print(effective_limit.amount)  # record this for the rollback

spend_limit = client.beta.organization.spend_limits.set(
    scope={"type": "user", "user_id": "user_01AbCdEfGh"},
    amount="500000",
    period="monthly",
)
```

Amounts are strings in minor units such as cents. The Enterprise Admin API key needs `read:spend_limits` and `write:spend_limits`, and the raise should be gated on the incident management system.